An online coding school lets an agent run students' submitted programs and give feedback. Every student's session currently goes through one shared setup with one key, and the lead developer worries about what a malicious submission could reach if it got hold of that key.

The school uses self-hosted sandboxes in Claude Managed Agents (beta) on the Claude API. There, the environment service key (`ANTHROPIC_ENVIRONMENT_KEY`) is scoped to one environment's work queue. In a shared environment, that scope takes in every session.

When untrusted code runs in the sandbox, consider provisioning a separate workspace and environment for each trust boundary, such as each student. A key then reaches only that boundary's sessions.

Cloud platforms differ, because workers there use platform credentials. On Claude Models on Google Cloud (Anthropic managed), the worker's IAM role covers every workspace in the project, so use a separate project for each untrusted workload.